**Temp directory `owned by uid` in Claude Code**

Claude Code on macOS and Linux refuses a private temp directory whose owner isn't the expected user, because another user may have pre-created it:

```text
Temp directory /tmp/claude-501 is owned by uid 502, expected 501. Refusing to use it — another user may have pre-created it. Set CLAUDE_CODE_TMPDIR to a directory you control, or ask an administrator to remove it.
```

Set `CLAUDE_CODE_TMPDIR` to a directory you control, leave the refused path alone, and start Claude Code again. That workaround also applies to the other temp directory failures.